**Resolving "File is covered by a Read deny rule"**

Claude Code's "File is covered by a Read deny rule" error means that an Edit or Write call targeted a path matched by a `Read` deny rule. If Claude should be able to change the file, remove the rule or narrow it, either in `/permissions` or in settings. If the file must stay untouched, keep the rule and add an `Edit` deny rule for the same path, which blocks the NotebookEdit tool too.